**I heard self-hosted sandboxes for Managed Agents simply aren't available on Google Cloud. True?**

No. Self-hosted environments are supported on Claude Models on Google Cloud (Anthropic managed). What's missing is the pre-built tooling, which may be where the rumor started. Neither `ant beta:worker` nor the worker helpers in the Python, TypeScript and Go SDKs support that platform.

You write the worker yourself: a program that calls the Environments Work endpoints directly and runs the agent's tools on your infrastructure. It authenticates with Google Cloud credentials and needs `roles/claude.user` on the project. Environment keys generated in the Console won't be accepted. Also note that sessions on self-hosted Claude Managed Agents environments can't use memory stores on this platform, while `cloud` environments attach them as usual.